A product designer named Tomás keeps hearing colleagues call their AI agent a "teammate". To him it looks like one more tool that answers prompts, and he wants to know whether the difference is real before he changes how his group works.

The Claude Academy course "Building effective human-agent teams (beta)" takes up his question directly. Its topics include:

- the shift to multiplayer AI, and why multiplayer AI matters
- what makes an agent a teammate
- how a multiplayer agent is different from traditional AI tools
- what a strong human-agent team looks like

For his particular doubt, the entry titled "How is a multiplayer agent different from traditional AI tools?" is the closest match. "Why multiplayer AI matters" comes before it and gives the case for the shift. The course is labeled as beta.